The one-profile path of Enterprise Frontier Safeguards (EFS), where a single user profile serves the whole application, leaves out two steps: the eligibility check and the eligibility mark. It is a Claude Platform path, open to platforms that hold the key and bucket and that answer No to the question about their end users. Skipping those two steps doesn't loosen the rule on where the profile goes: it is used with that key and bucket and nothing else.